# How to create a Workspace on the Claude API with curl

A Workspace is created by sending a POST request to the Create Workspace endpoint of the Claude API, `/v1/organizations/workspaces`.

**1. Send the request.** Put the key in the `Authorization` header as a bearer token and send the settings as JSON:

```bash
curl https://api.anthropic.com/v1/organizations/workspaces \
    -H 'Content-Type: application/json' \
    -H 'anthropic-version: 2026-10-21' \
    -H "Authorization: Bearer $ANTHROPIC_API_KEY" \
    -d '{
          "name": "Workspace Name",
          "display_color": "#6C5BB9",
          "external_key_id": "ekey_01SDCCSbTxrXDpWc1phhtcfK",
          "tags": {
            "env": "prod",
            "team": "platform"
          },
          "user_profile_id": "uprof_01SDCCSbTxrXDpWc1phhtcfK"
        }'
```

Only `name` is required. The `external_key_id` field names a customer-managed encryption key (CMEK) configuration and needs CMEK to be enabled for the organization. An attached key can't be detached or replaced, and an attached user profile can't be replaced or removed later.

**2. Read the 200 response.** Success returns an object whose `type` is `"workspace"`. Its `id` looks like `wrkspc_01AbCdEfGhJkLmNpQrStUvWx`, and it also carries `archived_at`, `compartment_id`, `created_at`, `data_residency`, `display_color`, `external_key_id`, `name`, `tags` and `user_profile_id`.

**3. Check the data residency values.** This request leaves out `data_residency`, so the response fills in the defaults:

```json
"data_residency": {
  "allowed_inference_geos": "unrestricted",
  "default_inference_geo": "global",
  "workspace_geo": "us"
}
```

**4. Handle a failure.** When the call fails for a reason specific to Create Workspace, the code that names the reason is in the response body at `error.details.error_code`. The endpoint can also return the general HTTP errors that any API method can return, so a handler needs a branch for those as well.